A museum's digital producer needs a page for a children's science exhibit. She worries that an AI tool will start writing code at once, with no thought about who the page is for or what mood it should have.

The Frontend Design plugin, listed in the Claude marketplace, works in the opposite order. According to its listing, it establishes a design framework before coding. That framework identifies three things: the purpose of the interface, its audience, and a specific aesthetic direction, meaning a chosen visual style. The listing names brutalist, maximalist, retro-futuristic, luxury and playful as examples of such directions, and its list ends with "etc.", so these five are not the only options. For the exhibit page, this means the questions of what it is for, who will view it and which style it takes are settled first, and the code comes afterward.